**Guiding Claude's behavior on API version `2026-10-21`**

A developer who wants to shape how a Claude model responds on Claude API version `2026-10-21` should describe the desired behavior in the prompt. Prompting is the approach that Anthropic recommends in place of three request parameters that this version removes. Migration means deleting those parameters from each request, since including them produces a 400 error. The ones to leave out are `temperature`, `top_p` and `top_k`.